Home cooks talking to a pantry-inventory assistant get nothing on screen until Claude has finished a whole reply, and a question that needs three lookups means three silent pauses. The app uses the Claude SDK tool runner, the beta helper that executes tools when Claude calls them and manages the request/response cycle.

Enabling streaming on that runner removes the wait for complete responses. A turn is one API call in the loop. With streaming on, each iteration of the runner yields a stream object, and the code iterates that object for events, handling the turn's response piece by piece. In Python:

```python
runner = client.beta.messages.tool_runner(
    model="claude-opus-5-6",
    max_tokens=1024,
    tools=[check_pantry],  # defined with @beta_tool
    messages=[{"role": "user", "content": "Do I have enough flour?"}],
    stream=True,
)
for message_stream in runner:
    for event in message_stream:
        print(event)
```

The PHP tool runner cannot currently stream, and the Rust SDK has no tool runner.